**What Phase 5 (Implementation) does in `/feature-dev`**

Phase 5 (Implementation) of the `/feature-dev` workflow, part of Anthropic's Feature Development Plugin, has the goal of building the feature. Once the user approves, the workflow directs Claude to read all relevant files identified in previous phases and to implement the architecture chosen in Phase 4 (Architecture Design), using the patterns discovered in Phase 2 (Codebase Exploration). Claude is also told to follow codebase conventions strictly, to write clean, well-documented code, and to update todos as progress is made.